# Design note: where a cloud thread's capabilities come from

In Claude Code Projects (public beta), a thread is a worker session that the coordinating conversation starts, and a cloud thread is one that runs as a cloud session. What such a thread can read and reach comes from three sources, and planning a project means knowing which source supplies what.

**From the project.** A cloud thread begins with the project's repositories and files, its instructions, and its memory. It also gets the `CLAUDE.md` in each of the project's repositories.

**From the cloud environment.** The project's cloud environment sets the thread's network access, environment variables, network secrets, and installed tools. The default environment already reaches common package registries. It needs attention only when the work calls for other domains, a secret, or a tool that isn't preinstalled.

**From your claude.ai account.** Threads can use the connectors on your account, but only those that the environment's network access allows. When the work depends on an MCP server, confirm that it shows as connected at claude.ai/customize/connectors.

**What does not carry over:**

| Item | Reaches a cloud thread? |
|---|---|
| Repository `CLAUDE.md` | Yes |
| Repository `.mcp.json` servers | No |
| `.claude/settings.json` hooks, permission rules, and `env` | No |
| The Claude Code setup on your own machine | No |

Two consequences follow. A variable set under `env` in a repository's `.claude/settings.json` is absent from the thread, whose environment variables come from the cloud environment. An MCP server listed only in `.mcp.json` is absent as well, so check your claude.ai connectors for it.